# Glossary: terms inside the Claude Messages API `thinking` object

**`type`.** This key selects the mode on a `messages/create` request. Its four values are `"adaptive"`, `"disabled"`, `"between_tools"` and `"enabled"`, and support differs by Claude model.

**Adaptive thinking.** Selected with `"adaptive"`, this mode leaves Claude to determine whether to think and how much. It may be combined with `display` and `block_binding`.

**Extended thinking.** The value `"enabled"` selects this deprecated mode, in which Claude thinks against a token budget. `display` and `block_binding` are optional with it. On a model that accepts both modes, choose `"adaptive"`.

**`budget_tokens`.** This is the token budget for extended thinking. It is required with `"enabled"` and is not a field of the other three types.

```json
{"thinking": {"type": "enabled", "budget_tokens": 8000, "display": "summarized"}}
```

**`"between_tools"`.** Under this type there is no up-front thinking, and progress updates come back with text. It takes no other fields. Claude Sonnet 5.5 alone accepts it, at `low`, `medium` or `high` effort. At `xhigh` or `max`, or on any other model, the result is a 400 error.

**`block_binding`.** Part of preserved thinking, this field works with `"adaptive"` and `"enabled"`, and it requires the `thinking-binding-controls-2026-08-01` beta.

**`display` and `display_`.** The `display` field sets which text the thinking blocks hold. Ruby developers meet two spellings of it: a plain hash takes `display:`, and the typed Ruby class uses `display_` with a trailing underscore.